# How to create a federation rule with the Claude API

The beta Create Federation Rule endpoint, `POST /v1/organizations/federation_rules`, adds a rule owned by your organization. A federation rule binds an external OIDC identity to Anthropic so that matching tokens can be exchanged for OAuth access tokens.

1. **Get the right credential.** The call needs an OAuth access token with the `org:admin` scope. Obtain one from `ant auth login --scope org:admin` or from a workload identity federation rule. An Admin API key will not be accepted.
2. **Confirm what the rule refers to.** The federation issuer and the target service account must already exist in the same organization, and an invalid reference produces a 400 error. The workspace reference is validated too.
3. **Pick a name.** `name` is a slug of lowercase letters, digits and hyphens, between 1 and 255 characters. It has to be unique in the organization, and reusing one returns 409.
4. **Fill in the body.** Five parameters are required: `issuer_id`, `match`, `name`, `oauth_scope` and `target`. You also need `workspace_id` unless `applies_to_all_workspaces` is true. The other optional parameters are `description` (at most 2000 characters), `token_lifetime_seconds` and `attributes`, which is not yet supported.

Here `$OAUTH_TOKEN` holds the token from step 1:

```bash
curl https://api.anthropic.com/v1/organizations/federation_rules \
    -H 'Content-Type: application/json' \
    -H 'anthropic-version: 2026-10-21' \
    -H "Authorization: Bearer $OAUTH_TOKEN" \
    -d '{
          "issuer_id": "fdis_01SDCCSbTxrXDpWc1phhtcfK",
          "match": {
            "claims": {
              "event_name": "push",
              "ref": "refs/heads/main",
              "repository_id": "123456789",
              "repository_owner_id": "987654321"
            }
          },
          "name": "prod-deploy-pipeline",
          "oauth_scope": "workspace:developer",
          "target": {
            "service_account_id": "svac_01SDCCSbTxrXDpWc1phhtcfK",
            "type": "service_account"
          },
          "workspace_id": "wrkspc_01AbCdEfGhJkLmNpQrStUvWx"
        }'
```

A successful call responds with the new `BetaFederationRule` object, including its tagged `id`.